Anthropic's full-detail instruction is an optional system prompt addition for Claude Opus 5.6 applications that call the Claude API directly. It begins "Do not set yourself a word, page or item target" and tells the model not to shorten its work by dropping points. The instruction exists because Claude Opus 5.6 is more concise than Claude Opus 5.5 and, rarely, too terse for detailed work such as legal review. Responses become longer and more expensive with it in place, so it belongs only in prompts where missing detail is a real problem and is not meant as a default.